Branch protection is the way to require the approvals a team wants before a GitHub pull request merges, and this holds when an agent is pushing commits to that pull request. Approving and merging are two actions that PR Steward, by design, is meant not to take. The agent, in public beta for Claude Team and Enterprise organizations, addresses review comments and attempts to fix failing checks and merge conflicts.